When a request is refused, Omar's homemade wrapper notices and tries again by another route. He is adopting claude-mythos-5 and claude-fable-5 and would like to retire the wrapper, but he reaches the models through more than one API provider.

Version 1.11.0 of the `ant` CLI, Anthropic's command-line tool, was released on 2026-06-09 and addresses both cases. It added API support for claude-mythos-5 and claude-fable-5, with support for server-side fallbacks on refusal, where the server handles the fallback. The same release added client-side fallbacks middleware, meant for API providers that do not support server-side fallbacks. Omar's choice therefore depends on the provider: server-side fallbacks where they are supported, and the client-side middleware where they are not. Either path begins at `ant` CLI 1.11.0, which is also the first version with support for these two models.